**Choosing where an upload lands**

Farid administers Claude Enterprise for a design agency. He wants a new brand-guidelines package placed in the creative team's own catalog, and his earlier uploads all went to a general one.

Create Plugin in the Claude Plugins API (`POST /v1/organizations/plugins`) has an optional `marketplace_id` form parameter, whose value is prefixed `marketplace_`:

```
-F 'marketplace_id=marketplace_...'
```

The ID must belong to an organization-owned `manual` marketplace, meaning one whose Plugins are uploaded. A marketplace whose Plugins are synchronized from a repository does not qualify.

Farid's earlier requests omitted the parameter. In that case the Plugin is created in the organization's library marketplace, an organization-owned `manual` marketplace that is created on first use. The API is available only to Claude Enterprise organizations without HIPAA readiness enabled.